**Postmortem exercise: the web tools that came back (Claude Managed Agents, Python SDK)**

This practice scenario follows a session whose built-in toolset had a permission policy of type `auto`, with `web_fetch` and `web_search` disabled.

**What happened.** A maintenance script rebuilt the session's `tools` list from tool types alone and sent it with `client.beta.sessions.update()`. Its toolset entry was `{"type": "agent_toolset_20260401"}`. Afterward the permission policy was `always_allow` and both web tools were enabled.

**Cause.** `sessions.update()` treats the `tools` and `mcp_servers` arrays as full replacements. When the new `tools` array drops the toolset's `default_config` and `configs`, or a custom tool's `permission_policy`, the policy reverts to `always_allow` and the web tools come back on.

**Repair.** The team resent the array with the toolset entry written out completely, alongside every other tool that the session had to keep:

```python
{
    "type": "agent_toolset_20260401",
    "default_config": {"permission_policy": {"type": "auto"}},
    "configs": [
        {"name": "web_fetch", "enabled": False},
        {"name": "web_search", "enabled": False},
    ],
}
```

**A complication during the repair.** The session was `running` by then, and this kind of update needs the status `idle`, so an interrupt had to come first. The team checked for async tools before interrupting. With async tools, `running` can mean that the agent is only waiting for a call, and an interrupt ends that work.

**Follow-up actions.**

1. The script now fetches the session with `GET`, edits the returned list, and sends it back with `POST`, even to add a single tool.
2. A test asserts that `default_config`, `configs` and each custom tool's `permission_policy` survive the edit.